An engineering team is building a release-notes monitor that follows updates to open source libraries. They have chosen Claude Mythos Preview (`claude-mythos-preview`) and need it to read live pages from the internet. The open question is where to host the model calls.

The feature they need is the Claude web search tool, which supplies real-time web content and cites its sources. For Claude Mythos Preview, it is supported in three places: the Claude API, Claude Models on Google Cloud (Google managed), and Microsoft Foundry.

The tool version depends on that choice. Google-managed Google Cloud offers only basic search, `web_search_20250305`. Microsoft Foundry is listed as basic-only too, except that deployments hosted on Anthropic have dynamic filtering, where Claude filters results with code before reading them. On the Claude API, Claude Mythos Preview can use dynamic filtering through `web_search_20260209` or later.